A web page rendered by PHP may not be able to wait 10 minutes, which is the default limit that the Anthropic PHP SDK places on non-streaming Claude API requests. A shorter limit, expressed in seconds, can be made the default for everything the client sends:

```php
use Anthropic\RequestOptions;

$client = new Client(requestOptions: RequestOptions::with(timeout: 20));
```

For one call that needs a full minute, pass `requestOptions: RequestOptions::with(timeout: 60)` to that call. The request option at work in each case is `timeout`.